**Q:** I assumed **Allow for this task** for slide decks in Claude Desktop on third-party (3P) resets whenever I close the app. Is that right?

**A:** Only partly. Before version 20.10192.0, every such choice ends at the latest when the app quits. In 20.10192.0 or later, that limit still applies to the choice for uploads, but the choice for creating and saving designs and decks stays with the task after a restart, and after the same user signs out and signs back in.

That lasting choice ends when the task is deleted or when another person writes in the task. If the sign-in doesn't name the user, as with an API key, signing out ends it too.